The marketing-claims-review skill from Anthropic's claude-for-legal repository (product-legal plugin) scales its suggested revision to the length of the asset. Short assets, meaning under 50 words or a tweet, headline, one-liner, tagline or short ad, get the actual revised copy ready to paste, and a meta-description of changes is never acceptable for them. Assets over 50 but under 300 words get revised copy with the fixes applied inline. Assets of 300+ words get a bulleted diff summarizing the changes.